# Review notes: a weekly and daily review setup in Claude Code Desktop

A teammate proposed two local scheduled tasks for the Claude Code Desktop app, both using the **Custom** option, which takes a cron expression evaluated in local time.

```
Task A schedule:  0 9 * * SUN
Task A prompt:    Summarize this week's commits.

Task B schedule:  0 9 * * *
Task B prompt:    Review the latest commits.
```

**Task A, schedule.** The form does not accept names for weekdays or months. Sunday must be a number, and the number is `0`, not `7`:

```
0 9 * * 0
```

**Task B, schedule.** This is valid and means 9:00 AM daily.

**Task B, prompt.** It assumes the run happens in the morning, which is not guaranteed. When the computer wakes or the app starts, Desktop looks back seven days for missed runs, launches one catch-up run for the latest missed time, throws away the earlier ones and posts a notification. A machine that sleeps all day could therefore run this 9am review at 11pm. Put the time rule in the prompt:

```
Only review today's commits. If it's after 5pm, skip the review
and post a summary of what was missed.
```

**Follow-up request.** The author also wanted tests every half hour. Custom cannot do that, because the form turns down any expression firing more than once per hour. Claude is not bound by that limit, so open a local Desktop session and say "run the test suite every 30 minutes." The same route handles a one-off future run, for example "next Monday at 9am, summarize the pull requests merged since Friday."